**Q: Can my Zoom Mail plugin drop any arbitrary HTML into the email the user is writing? I figured the composer would accept whatever markup I give it.**

Not arbitrary HTML. A mail plugin built with the Zoom Apps SDK can insert HTML into the active Zoom Mail composer, but that HTML must comply with Tiptap HTML specifications. The method is `insertContentToMailActiveEditor`, which takes an object with an `html` property. The Zoom Mail reference in the partner-built Zoom plugin for Claude shows it called on `sdk`, a variable assigned from `window.zoomSdk`:

```javascript
await sdk.insertContentToMailActiveEditor({
  html: '<p>This content will be inserted into the email body.</p>'
});
```

In the same reference, `insertContentToMailActiveEditor` is also the capability requested when the plugin calls `sdk.config` at startup.